**Same request, same API version, different result per model**

Send one Claude Messages API request to two models and it can succeed on the first and fail with a 400 error on the second. That happens when the last item in `messages` is an `assistant` turn that the developer wrote. The dividing factor is the model: Claude 4.5 and earlier ones that are still in service take such a turn, and all others don't. Pinning an older or newer API version changes nothing. The feature at issue is the prefill.